# Release checklist for a hand-written browser use integration

Run through this list before shipping an application that processes calls from Claude's browser use tool (`browser_toolset_20260801`) itself, with a supported model such as `claude-opus-5-6`. The Python and TypeScript SDKs also have a browser toolset class, in beta. The items below concern code that does the handling directly. A "member" is one of the toolset's operations, such as `navigate` or `read_page`.

- [ ] **The whole response is scanned.** The code loops over `response.content` and picks up each `tool_use` block. A turn may hold one call or many, so taking only the first block loses work.
- [ ] **Dispatch uses two keys.** A block is routed by the pair of `toolset_name` and `name`. Matching on `name` by itself is unsafe, since a custom tool in the same request may be named like a member.
- [ ] **The number of results equals the number of calls.** A call without a `tool_result` makes the API reject the next request.
- [ ] **Unsupported members get an answer.** When the model names a member that the executor lacks, or one that the application disabled, the block receives an error result and is never silently discarded.
- [ ] **Streaming waits for the end of the turn.** In a streamed response, each member's `input` comes as one complete `input_json_delta`, not in fragments. Browser actions still begin only after the turn has finished.
- [ ] **Security has been reviewed.** Everything a webpage supplies is untrusted input, and the actions the model takes can have real effects.